**Q: Our repo defines a custom agent called `Explore`. My understanding is that we need to rename it for the Claude Code self-hosted runner when sessions lack workspace trust. True?**

True. Claude Code 2.1.349 made a breaking change to the self-hosted runner: sessions without workspace trust ignore a repository's agent that is named like a built-in one, and `Explore` is such a name. The agent's tool and turn limits are ignored along with it, so restrictions you defined on that agent don't apply in those sessions. The fix Anthropic gives is to rename the agent, so that it no longer matches a built-in agent's name.